"The context layer for agentic software development" is how one plugin on the Claude marketplace describes itself. The phrase refers to supplying AI agents that do development work with the background they need from a team's own systems. That plugin is Unblocked. Its marketplace entry, found at claude.com/marketplace/plugins/unblocked, carries the tagline "Bring full context to every agent and AI tools."